**Before our primary owner flips the switch: does enabling the Compliance API affect sessions running on people's laptops?**

For a Claude Enterprise organization, yes. Enabling the Claude Compliance API starts two things there: activity recording, and transcript capture for local sessions, which are sessions on users' machines. Both begin as a result of enablement, which is the first setup step and comes before creating a Compliance Access Key.

The local-session transcript capture applies to Claude Enterprise organizations. Activity recording starts for any organization that enables the API. Keep in mind, too, that Claude Enterprise enablement happens at the parent organization level and cascades to every linked organization, so the decision is wider than a single organization in the tenant.